**Permanent actions and restrained alerts in email listeners**

Archiving, starring and similar actions are permanent side effects, according to a warning in the email-agent demo of anthropics/claude-agent-sdk-demos, so a TypeScript listener handler should take them with care. Alerts call for restraint too: they are reserved for truly important events, come with relevant quick actions, and carry a fitting priority level. An urgent message from the boss gets high priority:

```typescript
await context.notify(`Urgent from boss: ${email.subject}`, {
  priority: "high"
});
```

The Claude Agent SDK demo sets that level through the options argument of `context.notify`.